The tres-rollup-review skill in the TRES Finance plugin for Claude Code does two things only: it computes the impact of rollup rules and flags problems. It tells Claude never to propose new rollups or optimizations, which is the job of the tres-rollup-rules skill, and never to execute mutations. Every flag that it raises must carry evidence, in the form of a count, a date, a config value or a transaction hash.